Approval handling that looks only at built-in tool events leaves a gap in a Claude Managed Agents client: calls to MCP tools can wait for a decision too, and they arrive under a different event type. A PHP loop over the beta session stream therefore tests two types, `agent.tool_use` and `agent.mcp_tool_use`. Whether a given call is waiting shows in the `evaluatedPermission` property, whose value is `'ask'` for a paused call.

```php
$isToolCall = in_array($event->type, ['agent.tool_use', 'agent.mcp_tool_use'], true);

if ($isToolCall && $event->evaluatedPermission === 'ask') {
    echo "Call {$event->id} needs a decision\n";
}
```